Deleting an agent's session transcript is a step you take yourself on one part of Claude Platform, even if your organization has legacy zero data retention (Legacy ZDR). The transcripts persist until that deletion because the resource is stateful and lies outside the arrangement. The resource is Claude Managed Agents. Its self-hosted form is the exception to this rule, since there the transcripts are stored by you.